`environment_id`, a string, names the environment (the container provisioning template) for a new Claude Managed Agents session. It is one of two mandatory creation fields. The other is `agent`, which accepts either a string or an object. The seven remaining fields can be omitted: `title`, `resources`, `initial_events`, `vault_ids`, `budget`, `async_tools` and `metadata`. A minimal Python call looks like this:

```python
session = client.beta.sessions.create(
    agent=AGENT_ID,
    environment_id=ENVIRONMENT_ID,
)
```